**Where do I plug in my own rule for which sites Claude may visit?**

*New to the beta browser toolset in Anthropic's SDKs. I have a driver class, `MyBrowser`, that subclasses `BetaAbstractBrowserToolset20260801` and forwards its options to the base class. How do I attach a site check?*

Write a function, called a URL policy, and pass it to the constructor. Here `backend` is the object your driver uses to operate the browser.

```python
browser = MyBrowser(backend, url_policy=url_policy)
```

```typescript
const browser = new MyBrowser(backend, { urlPolicy });
```

The option is `url_policy` in Python and `urlPolicy` in TypeScript. Before your `navigate` method runs, the SDK calls the function with two arguments: the call's context, a `BetaURLContext`, and the URL as Claude wrote it.